About a week is how long each specialist agent took to go live in one customer example that Anthropic's Applied AI team reports. The agents covered finance, marketing, sales, and product. They were built on Claude Managed Agents, which pairs an agent harness with production infrastructure, and the company that shipped them was Rakuten.